Support tickets at a hotel chain are answered by a bot that uses prompt caching on the Claude API. Its developer hard-coded one discount for cache reads into the cost dashboard, then switched models, and now the dashboard disagrees with the bill.

Cache read prices vary by model, so a single figure cannot serve every model. The rates for prompt caching are published on the Claude Platform Pricing page, https://platform.claude.com/docs/en/about-claude/pricing, and the dashboard should take a rate per model from there.

A cache read costs 10% of the base input price, except on certain models: 5% on Claude Opus 5.6, Claude Opus 5.5, Claude Sonnet 5.6 and Claude Sonnet 5.5, and 2.5% on Claude Fable 5.2, Claude Mythos 5.2, Claude Fable 5.1 and Claude Mythos 5.1. On Claude Mythos 5.1 (verification required), that is $0.25 per million tokens against $10 for input.